Asking the user for 2–3 example companies is how Claude should begin when a niche sub-sector has no prepared list of starter names. A different gap affects requests limited to a region like Asia or Europe: the prepared names lean toward US businesses, so expanding through competitors (`get_competitors_from_identifiers`) matters more than usual. Both instructions are in the notes of the Sector Seed Companies Reference, used by the S&P Global plugin's funding-digest skill.